Tom manages a year-long office renovation. The specs, contractor meeting notes and research on materials keep piling up, and he and his colleagues re-upload the same documents whenever they ask Claude a question.

A Project in the Claude apps suits this work. Projects are best for long-term context, reference materials and team collaboration, and Tom's renovation involves all three: it runs for months, it rests on a body of documents, and several people work on it. A project acts as a knowledge hub. Tom uploads the specs, notes and research files to it, and Claude draws on that information across every conversation within the project. A Skill, by contrast, defines a process for Claude to run. Tom would reach for one only if he wanted a repeatable workflow, such as structuring meeting notes in a specific format.